**Briefing: the Sigma plugin in the Claude marketplace**

Sigma is a plugin listed in the Claude marketplace on claude.com, at `https://claude.com/marketplace/plugins/sigma`. Its maker is Sigma Computing, and its entry carries the label "Anthropic verified".

The listing describes the plugin in one sentence: "Build finished Sigma dashboards and data apps from a conversation, connected to your Sigma organization." That sentence makes three claims.

The first concerns what comes out. Two kinds of product are named, Sigma dashboards and data apps, and the listing calls them finished.

The second concerns where the work starts. According to the listing, the dashboards and apps are built from a conversation.

The third concerns what the work is tied to. The word "your" addresses the person using the plugin, so the connection described is to that user's own Sigma organization.

Two companies appear on the entry in different roles. Sigma Computing is credited on the "Made by" line as the company that made the plugin, while Anthropic's name appears in the verification label.